The dial on an old kitchen radio has snapped off, and its owner, a retired baker with a 3D printer in the spare room, wonders whether a replacement is the sort of job Claude's 3D Print Designer plugin is meant for. It is. The plugin includes a component called `3d-print-designer`, whose description says to use it when someone needs a functional part for a 3D printer and describes it in words. The examples given are a bracket, box, holder, stand, hook, spacer, knob or adapter, and a radio dial is a knob. The component also applies when someone asks for an STL or 3MF file of such a part. The baker can either describe the knob he wants in plain language or ask directly for an STL or 3MF file of it.